**A Claude Code plugin I want relies on another plugin. Do I need to install that other one by hand first?**

Not when you're installing from a marketplace. A Claude Code plugin can declare other plugins that it depends on, and installing it also installs and enables those declared dependencies at the same scope. The success message lists them.

Enabling an existing plugin works differently, and the result depends on the state of each declared dependency:

- If the dependency is installed but disabled, Claude Code enables it along with the plugin.
- If the dependency isn't installed, the enable fails, and the message tells you to install the dependency first.

So installing fetches missing dependencies for you, while enabling only switches on dependencies that are already installed.